**Page thumbnails that never load**

Samir develops a viewer for an architecture firm whose agent, written with the TypeScript Agent SDK, reads long specification documents. He wants thumbnails of the extracted pages. The type definition lists a field for page images, yet it is undefined in every result his app receives.

The field is `pages` on the `"parts"` variant of `FileReadOutput`, the `Read` tool's result, and it is in-process only. The page-image bytes are delivered as image blocks in the `tool_result` content and aren't retained on the emitted `tool_use_result`, so the `pages` key is absent there. Samir takes the images from those blocks instead. For captions he uses the optional `firstPage`, the document page number of the first extracted page, which labels the page images in the `tool_result` content.

```typescript
import type { FileReadOutput } from "@anthropic-ai/claude-agent-sdk/sdk-tools";

function firstPageNumber(out: FileReadOutput) {
  return out.type === "parts" ? out.firstPage : undefined;
}
```